# Go-Live Review: Is This SPIRE Workload Ready to Call the Claude API?

Use this review before a service that gets its identity from SPIRE, the reference implementation of SPIFFE, first authenticates to the Claude API through Workload Identity Federation. The example service is a ticket classifier, and its federation issuer uses `discovery` mode.

**Gate 1: the identity exists.** The SPIFFE deployment must already be issuing workload identities, and the classifier needs a registration entry because it is a workload that calls the Claude API. Confirm as well that the classifier can obtain JWT-SVIDs, which are SPIFFE identities in signed JSON Web Token form.

**Gate 2: the identity is known exactly.** Record the classifier's SPIFFE ID, for instance `spiffe://prod.example.com/ticket-classifier`, following the pattern `spiffe://<trust-domain>/<path>`. This stable URI appears as the token's `sub` claim, and the federation rule has to match it.

**Gate 3: someone can do the Anthropic-side work.** Service accounts, federation issuers and federation rules are the three concepts involved. The person performing the setup should understand them and must hold permission to create each kind in the Claude Console for the Anthropic organization.

**Gate 4: Anthropic's side is configured.** The trust domain's discovery URL is registered as a federation issuer, and a federation rule matching the SPIFFE ID from Gate 2 is in place.

**Gate 5: a trial run completes.** The classifier asks the Workload API for a JWT-SVID, which SPIRE issues on demand, and then presents that token to Anthropic's token-exchange endpoint. Run this gate last, since the exchange relies on the issuer and rule from Gate 4.